**Code Quality Checks hook pattern**

Code Quality Checks, Pattern 8 in the hook patterns reference of Anthropic's plugin-dev plugin for Claude Code, runs linters or formatters on file edits. It uses a command-type hook on the PostToolUse event with matcher "Write|Edit", and the command runs a script named check-quality.sh. The listed use is automatic code quality enforcement.

```json
{
  "PostToolUse": [
    {
      "matcher": "Write|Edit",
      "hooks": [
        {
          "type": "command",
          "command": "bash ${CLAUDE_PLUGIN_ROOT}/scripts/check-quality.sh"
        }
      ]
    }
  ]
}
```